`stop_reason: "max_tokens"` on a Claude structured outputs response means the token limit cut the output off. Such a response can stop before it actually reaches the limit set in `max_tokens`. What it returns might be short, empty or incomplete, and it might not match the JSON schema supplied with the request, so it should not be parsed.